A Commercial organization that uses Claude Code with pay-as-you-go API keys under Legacy zero data retention (Legacy ZDR) might come across a page listing disabled Claude Code features and enablement steps. That page does not describe its arrangement. The content concerns a separate offering, ZDR for Claude Code on Claude Enterprise, and is meant solely for Claude Enterprise organizations. The page in question is the Claude Code ZDR documentation at `https://code.claude.com/docs/en/zero-data-retention`.